Imagine an eval of a Claude-powered app that prints one average and exits. That output is not enough for iterative improvement. For each individual case, the run also has to store what was said in full, which model answered, how many input, output and cache tokens were used, and how the case was graded. In `/claude-api hillclimb` these are the transcript, `model`, `usage` and the grade dict, and all four are mandatory per case.